Does a computer lose its link to Cowork when its user is signed out by their Claude Enterprise organization? It does not; the link remains. A Cowork link differs in this way from a trusted-device registration, which the person must set up again. Cowork-linked computers sit alongside API keys and Claude Code cloud sessions among the things left in place by `POST /v1/organizations/users/{user_id}/sign_out`, the Admin API member sign-out that is in beta.